While planning next year's upgrade, the lead developer of a language-learning app wants to know whether any Claude model comes with its own rule about how long conversations are stored.

Some do. Anthropic designates certain models as Covered Models, and these require 30-day data retention unless the organization qualifies to use them with zero data retention. The Covered Models are:

* Claude Fable 5.2, Claude Fable 5.1, and Claude Fable 5
* Claude Mythos 5.2, Claude Mythos 5.1, and Claude Mythos 5
* Claude Opus 5.6

If the app's shortlist includes one of these seven, the developer should look at the organization's retention setup before switching. A Claude API organization with standard data retention already meets the 30-day requirement. On the Claude API, a configuration that falls short causes requests to the model to return an error.